A student building a flash-card generator for a university course has no monitoring server and no wish to install one. She just wants evidence, printed where she runs her Java program, of each request it makes to Claude.

OpenTelemetry tracing in the Anthropic Java SDK can print each span, the record of one operation, to the console. The tracer provider gets a `SimpleSpanProcessor` wrapped around a `LoggingSpanExporter`, added with `.addSpanProcessor(...)`.

```java
var tracerProvider = SdkTracerProvider.builder()
    .addSpanProcessor(SimpleSpanProcessor.create(LoggingSpanExporter.create()))
    .build();
OpenTelemetrySdk.builder()
    .setTracerProvider(tracerProvider)
    .setPropagators(ContextPropagators.create(W3CTraceContextPropagator.getInstance()))
    .buildAndRegisterGlobal();

var client = AnthropicOkHttpClient.fromEnv();
// ... make calls ...
tracerProvider.close();
```

The provider is registered before the first call that should be traced. Once the flash-card requests have been made, the program calls `tracerProvider.close()` as its last tracing step.